Early in a trip-planning session, a travel app appended an instruction to quote prices in euros and switched on a rail-booking tool. After the conversation was condensed, neither change was in force.

The cause lies in how on-demand compaction works on the Claude API (beta `compact-2026-09-04`). It replaces summarized messages with a `compaction` block, and adoption is the first request that puts this block at the front. From adoption onward, text instructions from `role: "system"` messages inside the summarized range stop applying. The same happens to `tool_addition` and `tool_removal` blocks in that range. One exception covers tools only: if the block carries a `tool_changes` field, the tool changes carry over. Text instructions have no such exception.

The app should therefore track what it declared mid-conversation and re-declare it in a `role: "system"` message directly after the adopting request's new `user` turn.